To find out which event types a webhook endpoint receives, and to identify which endpoint an entry refers to, the Anthropic Terraform provider gives two read-only values per item. The event types come as a Set of String under `enabled_events`, while the endpoint's ID is under `id`. They are available on every entry that the `anthropic_beta_organization_webhooks` data source returns in `items`.